A text adventure game inserts a new system message whenever the player enters a different room, for example "The narrator now whispers" at turn twelve. The developer is trying Claude through an official OpenAI SDK and expects that instruction to stay at turn twelve.

Claude's OpenAI SDK compatibility layer handles it differently. It hoists all system and developer messages, meaning it lifts them out of the conversation wherever they appear. It joins them with a single newline (`\n`) between each and supplies the combined string as the Claude API's top-level `system` field, ahead of every message. The whisper instruction ends up beside the opening instructions and those for every earlier room, and its position in the conversation is lost.

To add system instructions partway through a conversation, the game should use mid-conversation system messages in the native Claude API.